**Q: Hate back-and-forth. Can I put everything in one line when I call the claude-api skill's latency command, or does it interview me anyway?**

One line works. Whatever follows `/claude-api latency-optimize` is taken as your request: a path, a change you want to try, a target or a question. The workflow starts from that text and doesn't ask you to repeat it.

```
/claude-api latency-optimize would caching shorten the wait in our chat handler?
```

Describing your latency problem in plain words, without the subcommand, is read the same way. For details you leave open, the workflow does the sensible thing, tells you what it assumed and carries on. Spending money and committing are exceptions, since each needs a yes from you.